**A git allowlist that blocks session startup**

Hassan put his own script in place of `git` on the machines that host his team's self-hosted runner for Claude Code. It permits only the git commands on his list. After an upgrade, sessions stopped starting.

Claude Code 2.1.341 (December 9, 2026) changed the git commands that start a self-hosted runner session, and a `git` wrapper must allow the new ones. The examples given were:

- `symbolic-ref`
- `for-each-ref`
- `version`
- fetches into `refs/worktree/`

Hassan adds these four to his wrapper's list. They were named as examples rather than as a complete set, so he also checks what else the wrapper rejects while a session starts and allows any other startup command that it blocks.